**Default tests and acceptance tests in the Anthropic Terraform provider, compared**

The anthropics/terraform-provider-anthropic repository has one test script, `scripts/test`, which behaves in two ways depending on the `TF_ACC` environment variable.

| | Default run | Run with acceptance tests |
|---|---|---|
| Command | `scripts/test` | `TF_ACC=1 scripts/test` |
| Acceptance tests | Not run | Enabled |
| Cost warning | The tests that could incur fees are left out | Acceptance tests could incur fees |

Run plainly, the script executes the schema and unit tests:

```sh
$ scripts/test
```

Acceptance tests are the ones that interact with real resources in the cloud. Because that could incur fees, the Anthropic Terraform provider leaves them off by default, and a developer has to opt in by setting the variable:

```sh
$ TF_ACC=1 scripts/test
```

Testing appears twice in the provider's pull request process. After forking the repository, creating a branch from main and making the changes, a contributor adds or updates tests as appropriate. Then, having updated the documentation if the change affects public APIs or user-facing behavior, the contributor runs the test suite and confirms that all tests pass. The pull request is opened after that, with a clear description of the change and its motivation.

Formatting has a separate script. The changes in a pull request should follow the project's code style, which is the standard gofmt code formatter, applied with:

```sh
$ scripts/format
```